**No permission for DNS or Claude settings? Start with IT**

When you cannot manage your company's DNS settings, or lack permission to manage Claude, your organization's IT Administrator is the person to contact before attempting single sign-on (SSO). Both the DNS settings of the company email domain and the company's Identity Provider (the login service for third-party applications, Okta and Google Workspace being examples) have to be within reach. These are prerequisites for configuring SSO on a Claude Team plan, an Enterprise plan or a Claude Console organization.